An application that calls Claude through a regional or multi-region Vertex AI endpoint has no equivalent endpoint to move to on Claude Models on Google Cloud (Anthropic managed). For that reason, reviewing where data must be located comes ahead of the migration work. Individual requests can ask for US-only inference with `inference_geo: "us"`, but the platform's location value remains `global`.